**How a Claude Platform on AWS request reaches Anthropic**

Claude Platform on AWS is the offering in which Anthropic operates Claude while AWS supplies authentication, IAM access control and billing. When a request arrives, the Claude Platform on AWS gateway calls `sts:GetWebIdentityToken` on the server side. That call to AWS Security Token Service (STS) mints a JSON Web Token (JWT), and the gateway forwards the JWT to Anthropic.

Two setup requirements relate to this step. The first belongs to the AWS account. The STS capability that issues these tokens is called outbound web identity federation, and every AWS account starts with it disabled. It has to be switched on once per account:

```bash
aws iam enable-outbound-web-identity-federation
```

A reply of `[ERROR] (FeatureEnabled) ... already enabled` means that the setting is on and nothing more is needed. To confirm the state and see the account's issuer URL, run:

```bash
aws iam get-outbound-web-identity-federation-info
```

Skipping the enable step is the most common setup error on the platform. Until the step is done, every request returns `"Outbound web identity federation is disabled for your account"`.

The second requirement belongs to the IAM principal, meaning the identity that makes the call. It needs `aws-external-anthropic:CreateInference` on the workspace, together with `sts:GetWebIdentityToken` and `sts:TagGetWebIdentityToken`. If a call fails with a 403 `permission_error` that names either STS action, grant both of them to the principal that the error message identifies.

The two failures therefore point to different places. The "disabled" message calls for an account setting, and the 403 calls for a permission grant to one principal.